**Question: Free text can't use up a task budget, right?**

I heard that the speed note the API puts into Claude Opus 5.6's system prompt costs nothing. So I can leave it out of my capacity planning for long agent runs?

**Answer:** Leave it out of your cost figures only. You aren't billed for the text of the note, which tells Claude Opus 5.6 its approximate writing speed. It still counts toward the context window, and it counts toward any task budget that you set. Billing and capacity are separate here: the note adds no charge for its text yet occupies room in both. It's short, but it's present on Claude Opus 5.6 even without a system prompt, and no request parameter removes it.